Business-pulse, which builds a one-page business snapshot within Anthropic's small-business plugin, offers four narrower cuts on request. "Just cash" or "financial check" returns only Cash & Finance plus risks related to accounts receivable (AR). "Pipeline only" or "deals check" returns only the Pipeline section plus stalled-deal risks. "Watch list" or "anything urgent" returns the Watch List and all risks, with no metric sections. "Quick snapshot before a call" returns just the TL;DR and the #1 Priority, without full sections.